**I wrote a small classifier that guesses how hard each prompt is and decides how much thinking to allow before calling the Claude API. Can I delete it?**

You can, provided you are happy to let Claude make that decision and your model supports adaptive thinking. Send this with each request:

```
thinking: {type: "adaptive"}
```

Adaptive thinking puts Claude in control of when it thinks and how much. Claude determines the depth separately for every request, which is the job your classifier has been doing from the outside. The mode has no token budget to tune, so there is no number for the classifier to feed in anyway. To adjust thoroughness against token efficiency, use the separate effort parameter, `output_config: {effort: ...}`.